**`max_retries` in a `pause_turn` loop**

`max_retries` is a local variable that caps how many continuation requests Python code makes for an Agent Skill paused by the Claude Messages API. Each pass exits if the stop reason is anything other than `pause_turn`. Otherwise it appends the response content as an assistant turn and calls again with the same container and tool. Here `response` is the first response, `messages` the conversation and `skills` the original Skill list:

```python
max_retries = 10
for _ in range(max_retries):
    if response.stop_reason != "pause_turn":
        break
    messages.append({"role": "assistant", "content": response.content})
    response = client.messages.create(
        model="claude-opus-5-6",
        max_tokens=4096,
        container={"id": response.container.id, "skills": skills},
        messages=messages,
        tools=[{"type": "code_execution_20250825", "name": "code_execution"}],
    )
```